**Q: Does the order of my startup code matter for tracing? Our Python worker sends a warm-up request to Claude as soon as it boots, and OpenTelemetry gets initialized a bit later.**

Order matters. The Anthropic Python SDK needs a tracer provider (the OpenTelemetry object that produces spans) registered before the first call you want traced, so if that warm-up request should appear, move the registration above it. Registration is one line, `trace.set_tracer_provider(provider)`. With that done, an ordinary `Anthropic()` client needs no additional option for its calls to be traced:

```python
from anthropic import Anthropic
from opentelemetry import trace

trace.set_tracer_provider(provider)  # your configured TracerProvider

client = Anthropic()
message = client.messages.create(
    model="claude-opus-5-6",
    max_tokens=1024,
    messages=[{"role": "user", "content": "Hello, Claude"}],
)
```